A pull request under your GitHub name or a Slack message from your linked account can come from automation that you set up. That is how a Claude Code cloud scheduled task (research preview, earlier called a routine) acts: its commits, pull requests, Linear tickets, and other connector actions go out through your own identities on those services. The task is owned by your individual claude.ai account, which is also where each run is counted for usage and limits.